**Do I have to pick thresholds and counts before I can try automatic cleanup of tool output?**

No tuning is required to start. Tool result clearing is part of context editing, a Claude API beta, and you can enable it by naming only the strategy type, `clear_tool_uses_20250919`. Every other option then uses its default, including a trigger of 100,000 input tokens and 3 tool uses kept. With the Python SDK, call the beta messages endpoint and pass the beta name:

```python
client = anthropic.Anthropic()

response = client.beta.messages.create(
    model="claude-opus-5-6",
    max_tokens=4096,
    messages=[{"role": "user", "content": "Find recent news on battery recycling"}],
    tools=[{"type": "web_search_20250305", "name": "web_search"}],
    betas=["context-management-2025-06-27"],
    context_management={"edits": [{"type": "clear_tool_uses_20250919"}]},
)
```